Because other people can read Slack channels, posting a business briefing automatically could embarrass the owner, spam a team or put the financial data in front of everyone. A closing message like "I've posted this to #general." when the owner never asked for a post is the outcome to avoid. Claude is told instead to offer the post, ask which channel, and write to Slack only once the owner replies with a specific yes and a channel name. Anthropic's small-business plugin states this rule in the gotchas file of its business-pulse skill.